**Removing a scheduled prompt**

When a prompt scheduled on a cron schedule is no longer wanted in a TypeScript Agent SDK session, the job is removed by its ID. That ID comes back from the `CronCreate` call that set the job up. Claude passes it as `id` to the `CronDelete` tool, whose input type is `CronDeleteInput`:

```json
{ "id": "<ID returned from CronCreate>" }
```